**Q: I'm new to Claude Code and think I enabled the screen reader mode. How can I tell whether it worked?**

Listen to or read the first line of the session, because Claude Code announces there that screen reader mode is on. In Claude Code v2.1.206 and later, the announcement also says how the mode was enabled. Starting with `claude --ax-screen-reader` gives:

```
[Screen Reader Mode: on via flag]
```

The ending becomes `via env` when the environment variable `CLAUDE_AX_SCREEN_READER=1` enabled it, and `via settings` when `"axScreenReader": true` in `~/.claude/settings.json` did. The mode itself is available from version 2.1.181, while this exact wording applies from v2.1.206.